Creating a cross-platform mobile app, validating it, migrating it and deploying it are the four tasks that one Claude marketplace listing names for applications built with the SAP Mobile Development Kit, abbreviated MDK. The listing presents this work as AI-assisted development, and the plugin that it describes is called the SAP MDK MCP Server.